A recruiting agency sends résumé-summary work to Claude as message batches, which are requests grouped for batch processing. Its billing tool needs to see each batch, and the developer would rather not track where one page of results ends and the next begins.

In the Anthropic Java SDK, calling `autoPager()` on a page object walks through all results and fetches more pages as needed. On the synchronous client it works as an Iterable or as a Stream:

```java
BatchListPage page = client.messages().batches().list();

for (MessageBatch batch : page.autoPager()) {
    IO.println(batch);
}

page.autoPager().stream().limit(50).forEach(batch -> IO.println(batch));
```

The for-each loop visits every `MessageBatch` across all pages, which is what billing requires. The Stream form stops at 50 items and would suit a preview. On JDKs before 25, `System.out.println` replaces `IO.println`.